**`SystemMessageParam.Content` in the Claude API Java SDK v3**

`SystemMessageParam.Content` is the content class for system messages in v3 (API version `2026-10-21`), and `addSystemMessage` now takes it. Its blocks are `TextBlockParam`, not `ContentBlockParam`, so a text block is no longer wrapped:

```java
// Before
builder.addSystemMessageOfBlockParams(List.of(ContentBlockParam.ofText(textBlock)));

// After
builder.addSystemMessageOfBlocks(List.of(textBlock));
```

In beta, the blocks are `BetaSystemMessageParam.Content.SystemMessageContentBlock`, which has `ofText`, `ofToolAddition`, and `ofToolRemoval`.